**Does archiving a tunnel free its hostname?**

Archiving an Anthropic tunnel does not release its hostname for reuse. Each hostname is assigned by Anthropic, is unique globally, and never passes to a different tunnel, whether the original one is archived or not. In the public beta Anthropic Terraform provider (`anthropics/anthropic`), this hostname is the read-only `domain` attribute returned by the `anthropic_beta_tunnels` data source. Archived tunnels and their domains appear in its results only when `include_archived` is true.

```hcl
data "anthropic_beta_tunnels" "history" {
  include_archived = true
}

output "all_domains" {
  value = [for t in data.anthropic_beta_tunnels.history.items : t.domain]
}
```